**Q: Our `marketplace.json` has `relevance` on every plugin and it validates cleanly, yet nobody sees a suggestion in the Claude Code terminal. Isn't declaring it enough?**

No, an administrator has to take a second step. The `relevance` block defines when a plugin matches a session, but in the terminal, Claude Code users see no suggestions from a marketplace until it is allowlisted in managed settings. The administrator does that by adding the marketplace's name to `pluginSuggestionMarketplaces`:

```json
"pluginSuggestionMarketplaces": ["your-marketplace"]
```

The work is split by role: the marketplace operator writes the `relevance` entries, and the administrator enables the suggestions. For any marketplace other than the official Anthropic one, the administrator must also declare its source through `extraKnownMarketplaces` or `strictKnownMarketplaces`.